The path `../anthropic-go` is what the `ant` Claude Platform CLI gets linked to when a contributor names no SDK location at all, because it is the default of `./scripts/link` in anthropics/anthropic-cli. Reversing a link to another Anthropic Go SDK version takes one further command, which the repository's contributing guide gives as `./scripts/unlink`:

```sh
$ ./scripts/unlink
```